The channel-message tools in Claude Desktop's local Microsoft 365 connector take IDs, and Claude finds those IDs by listing the user's teams and their channels. The default permissions don't cover that listing. Two optional Microsoft Graph read scopes do, once they appear in the `scope` field of the connector's `managedMcpServers` entry and are consented on the app registration: `Team.ReadBasic.All` and `Channel.ReadBasic.All`.